An admin filling in the Asana connect form for Claude Tag may see a preselected box offering to include a plugin. It should stay selected, since it brings in the Asana plugin, which Claude needs in order to know how to call Asana's API. The offer does not always appear. Without it, the place to add the Asana plugin is Claude Tag's **Skills and plugins** tab.